Questions about QuickShipper deliveries, GeoNav vehicles, or books held in Balance.ge or 1C (OneSoft) can be put to Claude in everyday wording by a company in Georgia. Access of this kind is limited to read-only questions, so it is for looking information up. The Claude marketplace plugin that provides it is named Waybill.ge.